The Compliance API, which is available for Claude Enterprise plans, includes incognito chats. An incognito chat is a temporary Claude conversation that isn't saved to the user's chat history or to Claude's memory. Starting one on an Enterprise plan keeps the conversation out of those two places, but it does not remove the conversation from the Compliance API.